# Pairing session: two engineers fix a Compose upgrade of self-hosted Claude Managed Agents

**Mina:** The new release won't start on Docker Compose. It stops with `required variable CMA_PG_USER is missing a value`. Shall I add that line to `.env`?

**Tomas:** Not during an upgrade, unless the error from `keep-names.sh` asks for it. With that variable alone, or with a wrong volume name, the stack starts with an empty database. The message means that our database and volume names were never recorded, and `keep-names.sh` is the script that records them.

**Mina:** I skipped it. This terminal is still set up from preparing the new release.

**Tomas:** That's the terminal we need. Go to the old Compose directory and bring the old stack up, because the script reads the old containers. Then run it, using the full path of the new directory:

```bash
docker compose up -d
sh "<new-directory>/keep-names.sh" && cp .env "<new-directory>/"
```

**Mina:** Done. The new `.env` is overwritten.

**Tomas:** Since the script didn't run the first time, copy the settings file too. We'd do the same if it had failed.

```bash
cp compose.config.yaml "<new-directory>/"
```

**Mina:** Would we have noticed if we'd left that out?

**Tomas:** Not from a warning. The server would start with default settings and say nothing about it.

**Mina:** I had edited both new files for this release.

**Tomas:** Redo those edits now in each file that we overwrote. Then start the new release from the old Compose directory, a step that stops the old stack first. If it fails, `docker compose logs migrate cma-server`, run where `docker-compose.yml` is, prints the migration log for the schema change and the server log for what came after.